An organization that has a Business Associate Agreement (BAA) can meet an extra step when it adopts customer-owned storage, the beta Enterprise Frontier Safeguards option that keeps a workspace's Sealed Safety Data in your own bucket. Enterprise Frontier Safeguards has to be switched on in the Claude Console, with the checkbox about protected health information selected. The Admin API signals this requirement by failing the Amazon S3 bucket attach request with `error.details.error_code` set to `baa_confirmation_required`.